Technicians who service vending machines use an agent that queries sensors, error codes and parts stock in sequence. Its developer wants each reading weighed before the next step is chosen, and the technicians complain that the screen shows nothing while the agent works.

Three forms of Claude's thinking feature on Claude Platform apply. With interleaved thinking, Claude thinks between tool calls, about each result, before it acts, so a sensor reading can shape the next query.

The other two give the screen something to show. Progress updates are short notes that Claude writes between tool calls. They are returned as text while the reasoning stays hidden, and they can form a running log for the technician. Thinking titles are short status lines that say what Claude is working on, streamed while it thinks, and they can fill a status bar during the reasoning itself.